The Code of Conduct of anthropics/claude-code-playground, under the heading "Our Standards", lists five examples of behavior that contributes to a positive environment. Participants demonstrate empathy and kindness toward other people. They respect differing opinions, viewpoints and experiences. They give constructive feedback and accept it gracefully. They accept responsibility, apologize to those affected by their mistakes and learn from the experience. Finally, they focus on what is best for the overall community and not just for themselves as individuals.